**House rules for writing a Claude Platform cost report**

Reviewers return any report that breaks one of these rules.

**Rule 1: No platform claim without a lookup.** A sentence such as "this feature works on Vertex AI" needs a check of current documentation behind it. Availability of Claude Platform features on Amazon Bedrock, Vertex AI and Microsoft Foundry moves from release to release.

**Rule 2: An omitted parameter is reported as a default, never as zero.** When the code sets neither `thinking` nor `effort`, state what the model does in that case. If the default runs thinking, add its output tokens as a line of their own, because the request code hides them. Warn the reader as well that models differ in default effort, so a model change can raise or lower an unset `effort` by a level.

**Rule 3: Token totals are not the whole bill.** Search the requests for `speed`, `inference_geo` and any other parameter that carries a premium over the standard rate, and take the rates from Anthropic's Pricing page. Count responses with `stop_reason: "refusal"` too. Some of them are billed, and a meaningful share earns a separate line. Token counts alone show neither cost.

**Rule 4: Read a dynamic workflow before recommending edits.** A Managed Agents agent may start dynamic workflow runs, where a workflow written by the agent launches the agents that spend the run's tokens. Any proposal to change that agent or its surrounding application code must follow a reading of the workflow. Request approval first, since reading it is a paid model call.